The benefit of prompt chaining on Claude Platform is a reduction in inconsistency errors across scaled workflows. A chain is a series of prompts that together complete one complex task. The reduction comes from how the work is divided: the task is broken into smaller, consistent subtasks, and each prompt sent to Claude covers only one of them. The technique is described as reducing these errors, which is a narrower claim than removing them.